**My Windows meeting embed mostly works, but I'm not confident about how I handle callbacks and state changes. What should I review?**

The Zoom plugin's Meeting SDK Windows runbook names three things to confirm under event and state handling. Correlate meeting and session state changes with participant identity and role. Handle reconnect and waiting-room transitions explicitly. Keep callback, promise and event handlers idempotent, meaning that running a handler again has no additional effect; the runbook's stated reason is to avoid duplicate actions. These checks form step 4 of the preflight runbook in the Zoom plugin, a partner-built Claude plugin in Anthropic's knowledge-work-plugins repository, and they are meant to be done before deep debugging.